The KPI card template in the `/build-dashboard` skill, part of the data plugin in Anthropic's knowledge-work-plugins GitHub repository, is a small HTML block for one headline number. A `div` with class `kpi-card` wraps three child divs: `kpi-label` for the metric name, `kpi-value` for the figure, and `kpi-change` for the movement. The value div carries an id such as `kpi-revenue`, and the change div's id is that same id with `-change` appended.

```html
<div class="kpi-card">
    <div class="kpi-label">Total Revenue</div>
    <div class="kpi-value" id="kpi-revenue">$0</div>
    <div class="kpi-change positive" id="kpi-revenue-change">+0%</div>
</div>
```